Finding out which team member tagged Claude in a Claude Tag channel isn't something Claude Code telemetry reliably answers. Channel sessions run with Claude acting under the organization's shared identity, not necessarily as the individual who posted. Because of that, the OpenTelemetry attributes that describe the user, the `user.*` group, may not point to the person who tagged Claude.